A regional credit union built a member-support assistant on Claude, and its security analyst opens the admin pages every Friday to see who changed which security sign-off. A change made on Monday can sit unnoticed for days.

The Compliance API Activity Feed records changes in an organization's Security posture as activities. Once a security information and event management (SIEM) system stores those activities, detection rules can alert on them. Anthropic offers five sample rules:

* a risk was accepted
* a control was attested as Failed
* someone outside an allowlist changed an attestation
* one person made many attestation changes
* an attestation ended automatically

All five read `org_security_control_attestation_updated` activities. Each sample pairs a plain description with a query in no particular query language, so the analyst rewrites it in the SIEM's own syntax.